**New admin here. Who in our Claude organization is actually allowed to change the Claude Code settings that get pushed to everybody?**

Two roles can do it: **Primary Owner** and **Owner**. They manage server-managed settings, the configuration that Claude Code fetches from Anthropic's servers, in **Organization settings > Claude Code > Managed settings** on claude.ai. The feature is available on Claude for Teams and Claude for Enterprise plans, and you need one of those two roles to view the configuration as well as to edit it. Keep that access to trusted personnel, because a single settings change can apply to all users in the organization.